Token usage and spending in the Claude Code Analytics API are reported separately for every Claude model that was used. An identifier such as `claude-opus-5` appears in `model`. Four token counts follow under `tokens`: `input` and `output`, plus the cache-related `cache_read` and `cache_creation`. The cost estimate for that model is in `estimated_cost`. To read these per-model entries, iterate over a record's `model_breakdown` array.